A folder of freshly generated certificate files sits in Lucía's home directory, and she needs them in her cluster without leaving private keys behind.

The files came from the CA (certificate authority) script for the self-hosted Agent Proxy (public beta), which Claude Code runners register through. Lucía first confirms both pod conditions: apart from the cluster's own controllers and administrators, nothing else reads the proxy's secrets, and nothing else changes it. If she can't confirm both, she uses a VM.

From the script's `DEST` folder, she creates one Secret for the interception CA and one for the TLS files, replacing `<context>` with her cluster's context:

```bash
kubectl --context '<context>' -n agent-proxy create secret generic agent-proxy-ca --from-file=interception-ca.pem
kubectl --context '<context>' -n agent-proxy create secret generic agent-proxy-tls --from-file=tls.crt --from-file=tls.key
```

Once both Secrets exist, she deletes `interception-ca.pem` and `tls.key` from the folder and keeps the `.crt` files.